# The subject check across AWS, Google Cloud, and authorization servers

In Claude Tag's federated agent access, each identity token names its agent in the subject (`sub`) claim. All of an organization's subjects begin with the same **Subject prefix**, `wimse://identity.anthropic.com/org/<your organization ID>/agent/`, and an agent's ID follows it. A relying system can either list full subjects or accept everything under the prefix, and each platform writes those choices differently.

An AWS trust policy uses `StringEquals` on a full subject or `StringLike` on `wimse://identity.anthropic.com/org/<your organization ID>/agent/*`. Its condition keys start with `identity.anthropic.com/agents:`, and a companion `aud` condition uses `StringEquals` on `sts.amazonaws.com`. A mismatch appears in CloudTrail as `AccessDenied`, a code that a deleted or renamed role also produces.

A Google Cloud attribute condition admits the whole organization with `assertion.sub.startsWith("wimse://identity.anthropic.com/org/<your organization ID>/agent/")`. Where `attribute.org` is mapped from `assertion.tenant`, `attribute.org == "<your organization ID>"` has the same effect. Applying `==` to the bare prefix never matches, because no subject ends there; `==` suits full subjects only, and a condition that lists them must include the requesting agent. On both AWS and Google Cloud, check that a full subject starts with your prefix before adding it.

An authorization server must accept only your own agents' full subjects or, at the least, require the **Subject prefix** displayed in the **Connect an authorization server** dialog. Pinning `iss` and `tenant` amounts to the same test. The console's connection check does not run against token endpoints, which means nothing verifies this rule on your behalf.